**Is there a sample config for the self-hosted Claude Managed Agents server? Also, I copied a setting straight from Anthropic's self-hosting docs and my server refused it. Are the docs wrong?**

For the sample, look in the top directory of the release archive for `cma-server.example.yaml`. It annotates the common keys of the server's YAML settings file, which makes it a useful companion while you edit `compose.config.yaml` (Docker Compose) or the Helm chart's `server.config` value (Kubernetes). It covers the common keys, so don't treat it as a complete list.

As for the rejected setting: when the self-hosted documentation shows a setting and your server won't accept it, the remedy is to upgrade the server.